`/debug-zoom`, the debugging skill in the partner-built Zoom plugin for Claude, is called as a slash command followed by its arguments. The usage line in the skill's `SKILL.md` reads:

```text
/debug-zoom $ARGUMENTS
```

Here `$ARGUMENTS` stands for whatever the user supplies after the command name. The skill's argument hint, `<symptoms, error, or failing flow>`, indicates what that input should be: a description of the symptoms, the error, or the flow in the Zoom integration that is failing.